**sec-default README: the environment of an organization-defined hook**

According to the README of Claude Code's `sec-default` mod, an organization-defined hook is one in managed settings, one of a plugin managed settings install, or the managed status line and file suggestion commands. Its command starts from the environment, wrapped in `CLAUDE_CODE_SHELL_PREFIX`, as both stood before any `$.env.set` write by a person's plugin in this process. A managed HTTP hook's header variables and the time allowed to session-end hooks are read likewise. An organization's plugin's writes still reach the hook, and so does a value a later settings reload puts in place.